Reaching the spend cap, the monthly maximum set by an organization's Claude API usage tier, puts API usage on pause. The pause lasts until 00:00 UTC on the first day of the next month. An organization can end it earlier by requesting a higher limit, and moving to a higher tier restores access. For example, a Start tier organization that reaches $500 USD on the 12th is paused for the rest of that month unless it does so.